**How to fill in `network.deniedResolvedAddresses` in Anthropic Sandbox Runtime (srt)**

Before dialing an allowed hostname directly, the srt proxy resolves it and discards addresses in a denied set. The `network.deniedResolvedAddresses` setting extends that set with IP addresses or CIDR ranges that allowed hostnames must not resolve to. Entries may be IPv4 or IPv6, are written unbracketed, and apply to any port.

**Step 1: Decide on private-use space.** It is not denied by default, because allow-listing an intranet hostname is legitimate. If allow-listed names must stay out of it, list the ranges:

```json
{
  "network": {
    "allowedDomains": ["*.example.com"],
    "deniedDomains": [],
    "deniedResolvedAddresses": ["10.0.0.0/8", "172.16.0.0/12", "192.168.0.0/16", "100.64.0.0/10", "fc00::/7"]
  }
}
```

**Step 2: Write IPv4 and IPv6 ranges separately.** An IPv6 range broad enough to cover the IPv4-mapped block (`::ffff:0:0/96`), such as `::/0`, matches IPv4 answers on some runtimes but not others. Do not rely on it to deny IPv4.

**Step 3: Add addresses that reach the host without being assigned to it.** The check does not cover these automatically. A cloud instance's 1:1-NAT public address, a router port-forward, and a container or VM host-gateway alias all belong in the list.

**Step 4: Account for NAT64.** An IPv4 entry already matches IPv4-mapped, IPv4-compatible and IPv4-translated IPv6 addresses, plus 6to4 (`2002::/16`) and the NAT64 well-known prefix (`64:ff9b::/96`), all of which srt judges by the IPv4 address inside them. It does not decode the local-use prefix `64:ff9b:1::/48` or network-specific prefixes: RFC 6052 lets the IPv4 sit in several positions, so the layout cannot be recognised from the address alone. On such a network, add the prefix's translation of each range you deny. For `10.0.0.0/8` that is `<prefix>::a00:0/104`.